With two days left in a hackathon, a game developer wants her Claude Code plugin's tools to respond quickly and has little time to spend wiring things up. She needs to know how the connection options trade speed against effort.

The plugin-dev toolkit's comparison of MCP (Model Context Protocol) server types, in anthropics/claude-plugins-official, rates both. Latency is lowest for stdio, low for WebSocket, and medium for SSE (Server-Sent Events) and HTTP. Setup is easy for stdio and HTTP, and medium for SSE and WebSocket. Since her tool can run on her own machine, stdio, which executes a local server as a child process, gives her the lowest latency together with easy setup:

```json
{
  "my-server": {
    "command": "node",
    "args": ["${CLAUDE_PLUGIN_ROOT}/servers/my-server.js"]
  }
}
```